Natoma is a plugin listed in the Claude marketplace, at claude.com/marketplace/plugins/natoma. Its tagline reads "Access all your internal tools, enterprise apps & data." The page offers an "Add to Claude" link, which opens in a new tab and is the way to install the plugin. Below the tagline and link, the page gives a short description of Natoma and a list of its tools.